**Web search and `code-execution-2025-08-26` in the Anthropic Java SDK**

Anthropic Java SDK 1.4.0, released on 2025-05-07, added web search capabilities for the Claude API. Version 2.6.0, released on 2025-09-02, added client support for the `code-execution-2025-08-26` tool. The code execution tool had first been added in 2.0.0 (2025-05-22), so 2.6.0 is the release tied specifically to the `code-execution-2025-08-26` identifier.